Some restrictions on a Claude Code session can't be handed over to a restarted process, and changing renderers with `/tui fullscreen` (fullscreen rendering is a research preview) requires a restart. Launching with `--setting-sources`, a `--tools` allowlist, or a `--system-prompt` replacement creates such a restriction, among others. So do session-only deny or ask rules added by a hook or SDK permission update. Claude Code then stays in its current renderer, saves nothing, and lists its reasons with the message `Cannot switch renderers in this session`.